Claude for Government is delivered through a FedRAMP High authorized environment, which Anthropic describes as making it "safe to deploy and fast to approve." Anthropic's reasoning is that agencies build on a package that has already been assessed and do not start from zero. The company says capabilities reach the mission in weeks, not years. Government customers can also get Claude through Amazon Bedrock and Google Cloud Vertex AI.